**Briefing: Questions About Descript's Plugin for Claude**

*What is it, and where is it found?*
Descript is a video and podcast editor directed from Claude. It is listed as a plugin in the Claude marketplace at claude.com/marketplace/plugins/descript, with an "Add to Claude" button, and it covers transcribing, editing, cleaning up, and clipping.

*Can it work with recordings already stored in Descript?*
Yes. It finds recordings in the user's Descript drive, summarizes what was said, and drafts show notes from the transcript. The tools listed for the drive and for projects are `search_drive`, `get_drive_info`, `list_folders`, `list_projects`, `get_project`, and `open_descript`.

*Which tools concern jobs, uploads and feedback?*
The listing names `wait_for_job`, `list_jobs`, `cancel_job`, `report_upload_status`, and `send_feedback`.

*What can it make from a long recording?*
It can pick out the strongest moments and cut vertical social clips, adding captions and cropping to the speaker.

*How does finished work leave the plugin?*
There are three listed options for publishing and export. A user can create a shareable video link, export subtitles in the SRT file format, or send an editable timeline to one of three programs: Premiere Pro, DaVinci Resolve, or Final Cut Pro.

*What does a request look like?*
Two of the prompts that the listing suggests are "Remove the ums and long pauses, then cut this to 3 minutes" and "Make a 30-second promo from my footage, with music and b-roll," where b-roll means supplementary footage.